**`mcp-server-SERVERNAME.log` files in Claude Desktop**

Files named `mcp-server-SERVERNAME.log` contain the stderr (standard error) output of the Model Context Protocol (MCP) server that the file name identifies. Claude Desktop writes them to its log directory: `~/Library/Logs/Claude` on macOS, `%APPDATA%\Claude\logs` on Windows and `~/.config/Claude/logs` on Linux. These files are not limited to errors. Stdio servers, which use standard input and output, may send all of their logging to stderr.